Teachers and facilitators looking for short material on AI fluency will find three tutorials on Claude Academy, none longer than 10 minutes. Two of them concern the AI Fluency Index and run 10 minutes each: "Anthropic Education Report: The AI Fluency Index" and "A discussion guide for the AI Fluency Index". The shortest, at 6 minutes, is "Getting good at Claude: A research-backed curriculum". All three are in the AI Fluency collection.